**`federation.issuers.create` and `federation.issuers.list` (Anthropic TypeScript SDK, beta)**

`client.beta.organization.federation.issuers.create` makes a new federation issuer. It sends POST /v1/organizations/federation_issuers and returns a `BetaFederationIssuer`. Its sibling `client.beta.organization.federation.issuers.list` sends GET to that same path and returns a `BetaFederationIssuersPageCursor`. Neither beta method takes an issuer ID; each accepts only an object of request parameters, shown as `{ ...params }`, and is called on the SDK client `client`.

```ts
client.beta.organization.federation.issuers.create({ ...params }); // -> BetaFederationIssuer
client.beta.organization.federation.issuers.list({ ...params });   // -> BetaFederationIssuersPageCursor
```